**Will `claude setup-token` let throwaway CI runners start cloud sessions?**

*Our CI machines are wiped after every job. I figured the one-year token was made for exactly this.*

That token doesn't cover it. `claude setup-token` mints a one-year token that is inference-only. Controlling Claude Code cloud sessions takes the scope `user:sessions:claude_code`, and that scope is capped server-side at 30 days. As a result, no long-lived CI token exists today for dispatching cloud sessions from ephemeral runners, including test sessions against a self-hosted environment (public beta, Team and Enterprise plans).

Run `claude -p` from a long-lived CI host instead. Sign in there interactively with `claude auth login`, and repeat the login before the 30-day refresh-token grant ends.